Before approving an AI review step in CI, a DevOps reviewer named Siobhan raised a worry: could a malicious plugin trick the reviewing model into reading files on the runner or calling out to the internet?

The scan-plugins action from anthropics/claude-plugins-community addresses this in how `scripts/review.py` builds the request. It sends the policy prompt and all of the plugin's files to Claude with no tools. The model sees only the request, so it can't read the runner, run anything or use the network. When the plugin has at most 1.5 MB of text, everything goes in one request. Some non-text content is handled specially: zip archives of at most 4 KB are shown as hex, while images, fonts and documents are listed without their content. Siobhan should note that what is inside those images, fonts and documents is not sent for review.